**Someone on my team said the Google Compute Engine plugin for Claude skips reservations entirely. True?**

Your teammate is mistaken. The Google Compute Engine MCP server, as listed on the Claude marketplace, has two reservation tools: `get_reservation_basic_info` and `get_reservation_details`. One is named for a reservation's basic information and the other for its details. Both start with `get_`, and they are the only tools in the listing with "reservation" in their names. Listed just before them is `get_zone_operation`, a tool for retrieving a zone operation.